**Why a wildcard IAM statement exposes the Admin role on Claude Platform on AWS**

A principal meant to sign in only as **Developer** can still pick **Admin** in the Claude Console sign-in for Claude Platform on AWS if its policies allow `aws-external-anthropic:*`. The wildcard covers the sign-in permission `aws-external-anthropic:AssumeConsole` and permits both roles, and the same holds for any statement that allows the permission without the role condition. To close the gap, allow `AssumeConsole` solely in a statement conditioned on `aws-external-anthropic:Capability`, set to `developer` here or to `admin` for the other role.